Initialize UI is the third stage of the Zoom Phone lifecycle in the phone skill of the Zoom plugin, a partner-built Claude plugin in Anthropic's knowledge-work-plugins repository. It sets up Smart Embed, the Zoom Phone iframe served from applications.zoom.us, in three steps:

1. Load the Smart Embed iframe or script.
2. Wait for `onZoomPhoneIframeApiReady`.
3. Send `zp-init-config` and register event handlers.

Once these are done, the lifecycle moves on to Engage, where calls and SMS begin.